**`SubagentStop` hook (Claude Agent SDK)**

`SubagentStop` is a hook event in the Claude Agent SDK, available in both Python and TypeScript. A hook is a callback function that runs your code in response to an agent event, and this event marks the moment a subagent finishes its work. Register a callback under `SubagentStop` to monitor subagent completion. A typical use is logging a short summary each time one of the agent's subagents completes.

```python
async def subagent_tracker(input_data, tool_use_id, context):
    print(f"[SUBAGENT] Completed: {input_data['agent_id']}")
    return {}
```